Nothing to display, no error, and exactly 2–3 tokens generated: this combination can come back from the Claude Messages API, for example on a request to `claude-opus-5-6` that returns tool results. It typically happens when Claude has determined that the assistant turn is already complete, and tool results are a particularly common setting for it. Such an empty response reports `stop_reason: "end_turn"`, the same value as a normal finished answer, so Python code tells the two apart by content:

```python
is_empty = response.stop_reason == "end_turn" and not response.content
```